# Ownership map: what our infrastructure team has to run

Before budgeting for hosts, we sorted the Anthropic-provided tools on the Claude API by where they execute. Both groups are declared in a request's `tools` array, next to any tools we define ourselves.

**Anthropic runs these (server tools):** web search, web fetch, code execution, advisor, tool search and the MCP connector. They execute on Anthropic's infrastructure.

**We run these (client tools):** memory, bash, text editor, computer use, browser use and wait. Anthropic defines the schema, and our application performs the work.

**Two client tools are larger than they look.** Declaring `computer_toolset_20260801` or `browser_toolset_20260801` takes one entry, but that entry is a client toolset that exposes a fixed collection of member tools. Anthropic supplies the members' names, descriptions and input schemas. Every call lands on our side, so we need a handler for each member we leave enabled.

**Product boundary.** Client toolsets belong to the Messages API. Claude Managed Agents doesn't currently accept them as agent tools; it has its own built-in agent toolset, MCP toolsets and custom tools. The desktop and browser workers therefore stay on the Messages API.

**Gateway headers.** Our first release uses `memory_20250818`, `bash_20250124` and `wait_20261101` (the wait tool is part of async tools), plus web search, web fetch, code execution and tool search. None of them requires a beta header.